Changed memory files should be uploaded, and the in-flight work item stopped, before a self-hosted Claude Managed Agents worker exits. In the Anthropic Python SDK, `EnvironmentWorker` does both when the asyncio task running `worker.run()` is cancelled, so avoid killing the process. Route SIGINT and SIGTERM to the task's `cancel` through `loop.add_signal_handler`, then await it under `contextlib.suppress`:

```python
task = asyncio.create_task(worker.run())
loop = asyncio.get_running_loop()
loop.add_signal_handler(signal.SIGINT, task.cancel)
loop.add_signal_handler(signal.SIGTERM, task.cancel)
with contextlib.suppress(asyncio.CancelledError):
    await task
```